A single acceptance of the K-12 terms and the data processing agreement can cover every staff member of a US K-12 school or district. Admins also gain a route for moving teacher accounts that already exist on their domain, plus the standard Enterprise controls, namely the Compliance API, usage, roles, automatic account creation, single sign-on (SSO), and verified domains. These come from setting up a school or district organization under Claude for Teachers.